On any single Claude API workload, the majority of available speed-ups are not worth pursuing. The useful ones are found by locating the wait first. If a task makes many model calls in one loop, candidates include prefetching what the application already knows and moving steps to code; if tools are slow, running independent read-only calls concurrently may fit. Matching changes to the workload's shape in this way produces a short, reasoned list of levers, which beats a complete one.